**Two services to edit on a single host**

An aquarium runs its feeding-schedule server on one machine with Docker Compose and makes it available to Claude Enterprise. IT has announced that the machine's outbound traffic will go through a gateway from next week, and the developer needs to know which containers to tell.

In the MCP tunnel's `docker-compose.yaml`, two services get the forward proxy's address. `tunnel-client` already has an `environment` key, so the line joins it. `setup` has none, so the key is added. With all other settings omitted, the additions look like this:

```yaml
tunnel-client:
  environment:
    HTTPS_PROXY: http://proxy.example.corp:3128
setup:
  environment:
    HTTPS_PROXY: http://proxy.example.corp:3128
```

There is one exception: an install that deleted the `setup` service to use its own server certificate edits `tunnel-client` alone. The address starts with `http://`, `HTTP_PROXY` stays unset, and `NO_PROXY` isn't needed.